**I keep trying to POST a new tag key for our Claude projects and can't find the route. Is it `POST /project_tag_keys`?**

No such endpoint exists. The Claude Admin API can't create tag keys, and it can't create projects either. For tag keys and their lists of values, the project tags beta (header `ce-project-tags-2026-10-09`) gives you four requests, all under `https://api.anthropic.com/v1/organizations/apps`:

```
GET  /project_tag_keys
GET  /project_tag_keys/{project_tag_key_id}
GET  /project_tag_keys/{project_tag_key_id}/values
POST /project_tag_keys/{project_tag_key_id}/values
```

In order, these list the organization's tag keys, fetch one tag key, list the values on a key's list, and add a value to that list. The only write among the four is adding a value to a tag key that already exists.